A support-ticket tagger makes Claude Opus 5 call its labeling tool every single time by setting `tool_choice` to `tool`. On Claude Fable 5.2 the same Messages API request comes back as a 400 error.

Claude Fable 5.2 rejects forced tool choice, meaning both `any` and `tool`. There are two replacements. The developer can set `tool_choice` to `auto`, instruct the model explicitly to call the labeling tool, and mark the tool `strict: true`. Or the tagger can use JSON outputs in place of the forced call.

Organizations with customer-managed encryption keys take a different path, because strict tool use and JSON outputs aren't available for Claude Fable 5.2 there. Such a team keeps `auto` and the explicit instruction, and validates the tool input in its own code.